**Knowing the latest moment a bulk job can run**

An operations lead at a news archive submits a large tagging job to Claude on Monday afternoon and must tell colleagues when it will be over at the latest. Her script records the local clock at submission and adds a guessed margin.

The Claude API supplies both times. When she creates a batch with the Message Batches API (`POST /v1/messages/batches`), the returned `MessageBatch` object includes `created_at`, the time the batch was created, and `expires_at`, the time at which it will expire and end processing. The expiry falls 24 hours after creation, and batches can take up to that long to complete. Both values are RFC 3339 datetime strings, in the form `2024-08-20T18:37:24.100435Z`. She can parse `expires_at` and announce it as the deadline in place of her own estimate.